A developer at a museum, which licenses a Claude-based audio-guide scripting tool, has a personal checklist of bucket settings he applies by hand after every new bucket: block public access, keep old versions, encrypt by default. He wonders whether to run it here too.

He should skip it. The Terraform setup file for an Enterprise Frontier Safeguards (EFS) customer-held Amazon S3 bucket on Claude Platform already configures these, and the bucket configuration must not be edited after applying, except to set `review_expiry_days`. Object ownership is `BucketOwnerEnforced`. All four public access blocks are on: `block_public_acls`, `block_public_policy`, `ignore_public_acls` and `restrict_public_buckets`. Versioning is `Enabled`. Default encryption is `aws:kms` using the KMS key that the file creates, with `bucket_key_enabled = true`.

Each setting carries `prevent_destroy = true`, so Terraform refuses plans that delete or replace it while its block remains in the file.